**Q: What does Anthropic expect to happen to the single coding agent in 2026?**

Anthropic's 2026 Agentic Coding Trends Report expects it to give way to teams of agents. Trend 2 of the report, titled "Single agents evolve into coordinated teams," predicts that organizations in 2026 will be able to harness multiple agents acting together on task complexity that was difficult to imagine just a year earlier. The specific forecast is that multi-agent systems will replace single-agent workflows. Where a single agent handles every task sequentially in one context window, the multi-agent workflows that the report expects organizations to adopt maximize performance gains through parallel reasoning across separate context windows.